Losing every conversation and project for good, with no way to get the account back, is the result of deleting your Claude account. Your account information and other saved data become inaccessible too. Because nothing about this step can be reversed, export anything you want to keep from Claude on web or desktop before you go ahead with deleting the account.